A business that waits for complaints will miss most departing customers, because most of them leave without saying anything and simply stop ordering. Spotting them therefore depends on data rather than on reading sentiment. That premise opens the guidance on quiet customers and win-backs (attempts to bring lapsed customers back) that Anthropic includes in its Small Business plugin. The guidance is the file churn-signals.md, a reference for the plugin's review-reputation skill in the anthropics/knowledge-work-plugins repository on GitHub.